For questions about people and for analysis, a connected AI can use `confirm_speaker`, `list_voices`, `get_person_profile`, `relationship_map`, `track_commitments`, `consistency_report`, `research_topic` and `get_meeting_insights`. Finding stored material falls to `search_meetings`, `list_meetings`, `get_meeting`, `get_moment`, `search_context`, `get_screen_context` and `activity_summary`. Capturing and processing it falls to `start_recording`, `stop_recording`, `start_live_transcript`, `start_dictation`, `stop_dictation`, `add_note`, `process_audio`, `list_processing_jobs` and `get_status`. All of these are among the tools listed for Minutes Conversation Memory in the Claude marketplace.